Noor is a data analyst who writes no JavaScript, yet she would like the Claude Desktop app's Code tab to look like old paper by day and dark wood by night. Claude can write a Claude Code mod, a plugin that changes the interface, from her description. This requires Claude Code v2.1.324 or later in the Code tab.

She starts a local session in the Code tab and enters:

```text
make a mod that makes the app cream in light mode and dark brown in dark mode
```

Claude writes the mod's files. Claude Code then asks questions about those files and about hot reloading, and Noor answers them to approve the mod. The Code tab changes color when the mod loads. If the cream is too yellow, she tells Claude what to change. Claude Code in the terminal keeps its own colors.